The box office manager of a concert hall is wary of a chat assistant that reserves seats. One fan might hold too many, a hold might outlast its time, or someone might confirm seats that another person reserved. She asks her developer for working code that deals with this.

The entertainment example in Claude Commerce Agents, Anthropic's anthropics/commerce-agents repository, has it. Its ticketing engine enforces hold limits, expiry and ownership in the backend, following the repository's pattern for ordered flows: state is kept by session, and an out-of-order call raises an exception that becomes a readable tool result. The example's executor subclass relays the engine's messages to the model. Businesses in the repository's examples are fictional, and nothing in it places an order or takes payment.